"Parent organization: ______" reads a line in the setup checklist that a two-person podcast-editing startup copied from a larger company. They signed up in Claude Console to call the Claude API and never had anything above their account. All they want is a log of account events.

An organization like theirs is called standalone: a Claude Console organization with no parent organization. It is not part of any Claude Enterprise tenant, so the checklist line stays empty. For the Compliance API, a standalone organization authenticates with Admin API keys, passed in `x-api-key` to `https://api.anthropic.com` along with the `anthropic-version` header.

With the `read:compliance_activities` scope on the key, `GET /v1/compliance/activities` returns the Activity Feed they are after. The limit of 600 requests per minute is counted for their organization alone. Content endpoints for chats, files, projects and sessions serve Claude Enterprise data only, so those don't apply.